If `directory_connector` is set on a Connector returned by the Claude API, the Connector's `installation_source` reads `directory`, and if it is not set, `installation_source` holds some other value, such as `custom`. This pairing is a rule of the `BetaConnector` object, the record of a remote MCP server added by an organization. The object is part of the beta Connectors API for Claude Enterprise organizations only, which is closed to Claude Platform (Claude Console) organizations and to those with HIPAA readiness enabled.